During a planning meeting at a language-learning company, a junior engineer named Yuki proposes letting Claude roam freely with tools to grade written exercises, mostly because it sounds exciting to build. The grading steps have been fixed for years: check grammar, check vocabulary, write feedback.

Her lead points to the general recommendation for building applications with Claude: implement workflows wherever possible and resort to agents only when they are truly required. A workflow is a predefined series of calls to Claude, and an agent is a design where Claude plans its own use of tools. Agents are technically interesting, but an engineer's primary goal is to solve problems reliably, and users probably don't care about a fancy agent, because they want a product that works 100% of the time. Yuki builds grading as three predefined calls to Claude.